**My eval uses a second model as a judge. Do its tokens show up in the `$/run` figure, or must my runner add them in?**

They are counted when the row records them, and the runner does no cost arithmetic. In eval hill-climbing for a Claude-powered app, `cost_usd` is derived afterwards: each `results.jsonl` row's `usage` is priced at the rates of its `model`, and `judge_usage` is added at the rates of `judge_model` when those keys are present.

The full report viewer performs this derivation if it is on disk. Without it, compute `cost_usd` for each row at reporting time, pricing cache writes at 1.25× the input rate. Those per-row values are where the status table's `$/run` and `spend` figures come from.